Custom Home Screen widgets in Claude for iOS are widgets that Claude builds on request. A person asks Claude for one in a chat, then adds the result to the Home Screen of an iPhone or iPad. The feature is in beta on the Pro, Max, and Ultra plans. It is distinct from the Claude widget, which starts a new chat, dictation, or a photo.